**Q: I assumed the clinical trial protocol skill just runs a web search when it looks into FDA regulatory pathways. Is that how it works?**

No. The clinical-trial-protocol-skill, in Anthropic's anthropics/life-sciences GitHub repository, has built-in FDA database access for regulatory pathway research, and it goes to direct FDA database URLs rather than running generic web searches. The lookups happen in Step 1, the step that researches similar trials, FDA guidance and published protocols. The FDA device and drug databases it draws on are 510(k), PMA, De Novo, Drugs@FDA, Orange Book and Purple Book. This FDA access is listed as built-in, while the clinical trials MCP server, which the skill also requires, has to be installed or configured in Claude Desktop.